**Q: Our primary outcome is time to progression. Will the sample size script in Anthropic's clinical-trial-protocol skill handle that?**

It may not. Time to progression is a time-to-event endpoint, and the skill, in the anthropics/healthcare repository, cautions that its calculator, `scripts/sample_size_calculator.py`, may not support that type. For a time-to-event primary endpoint, Step 4 directs Claude to a different method: take a pattern-based approach drawn from similar trials and attach a disclaimer. The skill's README also states that its protocols are preliminary and do not substitute for review by a professional biostatistician.